**Q: We keep our internal Claude Code plugins in a GitHub repo. If I list them in the project settings, everyone has them automatically after cloning, right?**

Not entirely. The team's `.claude/settings.json` can register the marketplace and enable a plugin from it:

```json
{
  "extraKnownMarketplaces": {
    "acme-tools": {
      "source": { "source": "github", "repo": "acme-corp/claude-plugins" }
    }
  },
  "enabledPlugins": { "code-formatter@acme-tools": true }
}
```

Here `extraKnownMarketplaces` registers a plugin marketplace named `acme-tools`, and `enabledPlugins` enables its `code-formatter` plugin.

Two steps remain for each teammate. The marketplace entry takes effect only after that person trusts the repository folder itself, not just a parent folder. A plugin from an external source, such as a GitHub repository, also still needs each person to install it once.